An engineering manager, Sofia, has written a custom classifier for Claude Approvals that rates how risky a code change is. She wants to know whether its answers are right before she merges it.

Claude Code's `/eval-builder` command has a mode for this. At the Claude Code prompt in her terminal, she runs `/eval-builder classifier` followed by the classifier's name, here `change_risk`:

```text
/eval-builder classifier change_risk
```

The classifier's `outputs` key has to use `criteria` or `ordinal` types. The general requirements of the public beta also apply: a Claude subscription (API keys aren't supported, so `ANTHROPIC_API_KEY` must be removed before starting), Claude Code v2.1.346 or later, telemetry left on, and a full clone of a Git repository whose history includes bug fixes or reverts. Organizations with HIPAA enabled can't use the command on a Claude subscription.